Comparing an AI regulation with current practice requires a record of that practice. For this reason, the opening step of a gap analysis in Anthropic's ai-governance-legal plugin is to read `~/.claude/plugins/config/claude-for-legal/ai-governance-legal/CLAUDE.md`, the practice profile, and check that two parts are filled in: the regulatory footprint and the use case registry. Scoping, requirement extraction, the diff against that file, and gap prioritization follow in that order. These instructions to Claude come from the reg-gap-analysis skill in the anthropics/claude-for-legal repository.